**We chose `medium` effort to save tokens, but on our toughest debugging tickets Claude Opus 4.8 doesn't seem to think enough. What order should I try fixes in?**

Raise effort first. When a hard workload on Claude Opus 4.8 shows under-thinking at `medium`, the effort parameter is the primary lever. The `medium` level is designed for cost-sensitive use and gives up some intelligence to cut token usage, so your toughest tickets may simply need `high` or `xhigh`.

Prompting comes second. If you need finer control than a change of effort level gives you, ask for the thinking directly in the prompt. Also confirm that the request sets `thinking: {type: "adaptive"}`, because Claude Opus 4.8 has thinking off without it.